`sales.md`, `marketing.md` and `support.md` are three of the seven domain reference files that the data-context-extractor skill in Anthropic's Data Analyst plugin suggests creating. The sales file covers CRM, pipeline and opportunities. The marketing file covers campaigns, attribution and leads. The support file covers tickets, CSAT and response times. The skill recommends keeping each domain in a separate file.